**Thirty seconds before payroll**

Thirty seconds is the stated cost of checking whether the bank balance covers payroll, and that check is not dropped when an owner asks to "just run payroll." It is described as the reason the whole sequence exists. The forecast comes from cash-flow-snapshot in the first step, and the later payroll-prep step is barred from calculating it again, so every cash figure traces to one origin. These two prohibitions are instructions to Claude in plan-payroll, a skill in Anthropic's Small Business plugin.